A freelance web developer kept getting suggestions from her AI coding assistant that called functions her framework did not have, or that had been replaced versions ago. The README of Context7, a third-party Claude Code plugin maintained by Upstash, names this as a common problem with AI coding assistants and gives it two causes: outdated training data and hallucinated APIs, meaning interfaces that the assistant invents. According to the README, Context7 solves it by fetching current documentation and code examples directly from source repositories instead of relying on stale knowledge. For the freelancer, the material behind an answer would then come from the library's present documentation. The plugin is listed in Anthropic's `claude-plugins-official` GitHub repository under `external_plugins/context7`.